Partway through a turn, the primary thread of a Claude Managed Agents (beta) session may ask a model to weigh in on its plan or give a final review, then continue the task on its own. Those consultations are charged at the consulted model's rates, and subagent or other non-primary threads cannot make them. The consulted model is the session's advisor, meant for jobs a single agent should perform with outside judgment at key points. It is not available on Amazon Bedrock.